A security tester assessing a sales team's mobile app, which links to Zoom, writes down a scenario: an outsider captures the code that Zoom returns after a user approves access. She wants to know whether the captured code alone is enough to obtain tokens.

If the app uses PKCE (Proof Key for Code Exchange), it is not, according to the PKCE guide in the Zoom plugin of Anthropic's knowledge-work-plugins repository. The app generates a random `code_verifier`, keeps it secret, and sends Zoom its SHA256 hash, the `code_challenge`, during authorization. Exchanging the authorization code requires the original verifier. An attacker who intercepts the code and tries the exchange lacks the verifier and cannot generate a matching one. The guide's flow shows the Zoom OAuth server answering that attempt with "REJECTED: Missing verifier".